Members of a pottery studio book kiln time through an assistant whose instructions say "load", "firing" and "batch" for the same thing, offer "a typical request" as their only example, and describe scheduling in one rambling paragraph.

The instructions are an Agent Skill for Claude, and three core-quality checks address its wording: terminology should be consistent throughout, examples should be concrete rather than abstract, and workflows should have clear steps. The developer picks "firing" and uses it everywhere in `SKILL.md`, swaps the vague example for a real one, and numbers the procedure:

```markdown
## Schedule a firing

1. Ask for the number of pieces and the glaze
2. Find the next firing with free shelf space
3. Confirm the firing date with the member

Example: 6 mugs, celadon glaze, booked into Thursday's firing.
```